`/teaser [company]` is a command in the Investment Banking plugin, which Anthropic publishes in its GitHub repository anthropics/financial-services. The command drafts an anonymous one-page company teaser, which its instructions also call a blind teaser. Its argument is a company name, and the frontmatter of the command file declares both the description and the argument hint:

```yaml
---
description: Draft an anonymous one-page teaser
argument-hint: "[company name]"
---
```